A freelance developer building a tool for a podcast producer needs to find every call the producer recorded between two dates.

In the Zoom plugin for Claude, the Recording & Transcription guide lists a user's Zoom cloud recordings with a GET request to the `users/me/recordings` endpoint of the Zoom REST API, authenticated by an `Authorization: Bearer` header:

```javascript
const from = new Date(Date.now() - 7 * 24 * 60 * 60 * 1000).toISOString().split('T')[0];
const to = new Date().toISOString().split('T')[0];

const response = await axios.get(
  `https://api.zoom.us/v2/users/me/recordings?from=${from}&to=${to}`,
  { headers: { 'Authorization': `Bearer ${accessToken}` }}
);
```

The `from` and `to` values are date-only strings: `toISOString().split('T')[0]` keeps the part before the `T` and drops the time. This example covers the last 7 days. The results are read from `response.data.meetings`, where each meeting has a `uuid`.